An auction site's listing-description writer has a deploy step that swaps the identity server's signing key in one move: new key in, old key out, signing starts at once. Right afterward, Claude API sign-ins fail with signature errors and then recover without intervention.

The cause is caching in Workload Identity Federation (WIF). In the `discovery` and `explicit_url` modes, Anthropic caches the JWKS (the issuer's public key set) that it fetches. Exchanges of tokens signed with a newly published key might fail for up to 1 minute while that cache refreshes.

Splitting the swap into stages avoids the window. Publish the new key in the JWKS at least 15 minutes before the identity provider signs tokens with it. Leave the replaced key in the JWKS until the tokens it signed have expired. `inline` mode is different: it has no automatic refresh at all.